SessionStart is a Claude Code hook event that fires when Claude Code starts a new session or resumes an existing one. Whatever the attached script outputs is added to the conversation context, so Claude begins with that information already loaded. Anthropic lists injecting git status, loading TODO lists and setting environment context as common uses.

```json
{
  "hooks": {
    "SessionStart": [
      {
        "hooks": [
          {
            "type": "command",
            "command": "git status --short && echo '---' && cat TODO.md"
          }
        ]
      }
    ]
  }
}
```